**Predicting what my transcript viewer will show for advisor messages**

*Before I design the UI: how can I tell ahead of time whether a Claude Managed Agents (beta) advisor yields text? And can I add a "reasoning" panel?*

Go by the advisor model's behavior with the Messages API advisor tool (`advisor_20260301`), since Managed Agents mirrors its result variants. A model that returns plaintext results there, such as `claude-opus-4-8`, delivers readable text content to your session's client. A model that returns redacted results there, such as `claude-opus-5-6`, delivers `[{"type": "redacted"}]`, and only the agent reads the full advice, server-side.

Skip the reasoning panel. Advisor thinking is never surfaced, whichever kind of model you choose. One difference from the Messages API matters for parsing: advice arrives through thread events, not `advisor_tool_result` blocks.